The chief of staff at an investment firm has the house PowerPoint file ready to convert into something Claude can reuse, and she wants to know what else she will be asked. With the ppt-template command from the financial-analysis plugin in Anthropic's anthropics/financial-services repository, there are two further items. After loading the ppt-template-creator skill and before executing its workflow, Claude is told to gather the company or template name and the primary use cases.

The name matters because it is used for naming the new skill. The use cases describe what the template is mainly for, and the command gives pitch decks, board materials and client presentations as examples. She can prepare by settling on the firm's name as the label and noting that her decks are mostly board materials.